**Why a Claude project document has no Inference hooks verdict**

A document uploaded to a Claude project, or new content that replaces an existing document's content, can be saved even though the Inference hooks endpoint gave no verdict on it. The Compliance API activity feed can state the reason as `"circuit_breaker_tripped"`, `"failed_open"` or `"unspecified"`, and the value can also be null. That reason sits in `inference_hooks_not_checked_reason` on the `claude_project_document_uploaded` and `claude_project_document_updated` activities. Its absence from a record is not evidence that a check took place.

```json
{"inference_hooks_not_checked_reason": "failed_open"}
```